**Decision guide: does Smooth UX match your front-end problem?**

Smooth UX is a Claude marketplace plugin by Thinh Le, found in the Engineering and Code categories. Three questions help decide whether it fits a project.

**Is the front end built with React or Next.js?** Those are the two technologies that the plugin is meant for.

**Is the problem that the app feels unresponsive?** The listing names five techniques, and each can be matched to a complaint about an interface.

- Buttons seem to ignore clicks. The matching technique is that every click answers, moving through pressed, busy and done.
- Simple actions leave the user waiting for confirmation. The match is optimistic UI with revert, which shows the expected result at once and undoes it on failure. The plugin's single skill, smooth-ux, describes this as applying to predictable actions.
- Data is slow to arrive. The skill's description says that slow data shows content-shaped skeletons, which are placeholders in the shape of the coming content.
- Moving between routes gives no immediate sign that anything happened. The listing names instant route feedback.
- The interface needs animation. The listing's term for its approach is cheap motion.

**Does it matter who built the plugin?** Smooth UX is in the Verified developer tier, which the marketplace defines this way: "Verified plugins come from developers whose identity Anthropic has verified."